Claude.ai can do more for responsive design than generate code, according to Anthropic's article "Build responsive web layouts" (October 10, 2025). A developer can ask it to explain why a specific approach works, with a prompt such as "Why use flexbox with flex-wrap instead of CSS Grid for this navigation?" The article says Claude.ai then breaks down the trade-offs between layout methods, covering browser support considerations, layout flexibility and when each method makes sense for a given use case. Anthropic presents this as a way to build understanding of the underlying principles rather than just copying patterns.